**Q: I lead AppSec. Which of Claude's review and scanning tools do we lose if Claude Enterprise moves to a customer-managed key?**

Three of them are off in a Claude Enterprise organization with customer-managed encryption keys (CMEK):

- **Code Review** doesn't run on pull requests.
- **Claude Security**, which is in beta, is off regardless of your organization's settings.
- **Skill and plugin security scanning** can't be turned on.

The third has a consequence that is easy to miss. Installation isn't blocked when scanning is off: skills and plugins are still installed, just without a scan. Anthropic's list of features that turn off or change under CMEK is also not exhaustive, so other features might be affected beyond these three.